Deadlines within 14 days, 15–30 days and 31–60 days each get their own row in the litigation rollup, and a deadline that has already passed is flagged separately. In the risk table, only Critical and High matters are named by their slugs (short matter identifiers). Low and Medium appear as counts, though `--risk=medium` expands the Medium band. This layout is the template used by the `/portfolio-status` skill in the litigation-legal plugin of Anthropic's claude-for-legal repository.